**Nesting content under a Notion heading**

A heading in Notion can hold child blocks when it is toggleable, according to the notion-api skill in Anthropic's claude-tag-plugins repository. The payload field that relates to this is `is_toggleable`, which sits beside `rich_text` and `color` in the shape `{rich_text, color, is_toggleable}`. That payload is the same at each of the three heading levels the reference lists for the Notion API, which are the block types `heading_1`, `heading_2` and `heading_3`.